# Where automation begins and ends in WIF administration

Workload Identity Federation (WIF) on Claude Platform is configured through three kinds of resource: service accounts, federation issuers and federation rules. All three can be created and managed through the Admin API, on endpoints that share the `/v1/organizations` prefix. That makes it practical to hold the configuration in infrastructure as code, to provision it from CI, or to rebuild it in several organizations.

Access to these endpoints rests on one credential, an OAuth bearer token with the `org:admin` scope. Anthropic grants that scope to users and service accounts holding the admin role, and to nobody else. Its reach is the entire organization, because the endpoints disregard any workspace binding.

A token can come from either of two places. A person signs in at a terminal with the latest `ant` CLI and receives a token that acts as a user. A CI job or other automation federates instead, and its token acts as a service account. The two differ in permissions: some WIF management operations are closed to the federated token.

The boundary is sharpest at the start. For a workload to receive `org:admin`, a federation rule with `oauth_scope: org:admin` must target a service account whose `organization_role` is `admin`. That rule has to be created in the Claude Console, once for each organization. Granting organization-admin access to a workload is meant as a deliberate human action, so automation cannot arrange it for itself.

One such rule suffices. The single trusted workload behind it can then manage federation issuers and every workspace-scoped federation rule through the Admin API.